**Can I just swap `cma-server` for `cma-onprem` in Secret names?**

*Self-hosted Claude Managed Agents on Kubernetes, first installed before 0.15.0, with `earlierNames: true` in the server values file. I assume it's a simple prefix swap.*

The swap works for two of the three Secrets. That setting keeps the names used by 0.15.0 and earlier, which map like this:

| Secret holds | Documented name | Your name |
| --- | --- | --- |
| Database password | `cma-server-db` | `cma-onprem-db` |
| Inference provider's credential | `cma-server-upstream` | `cma-onprem-upstream` |
| Server API key and encryption key | `cma-server-keys` | `cma-onprem-server` |

The last row breaks the pattern. When a documented command names `cma-server-keys`, use `cma-onprem-server`, which has a different suffix as well as a different prefix.